A design lead is moving to another team, and his manager, Oluwaseun, wants to see the Claude projects tied to him so the handover covers them. The IT administrator she asks has only the person's name and no wish to scroll through every project in the company.

The administrator uses the Compliance API's List projects endpoint, `GET /v1/compliance/apps/projects`, which filters by user through the optional `user_ids[]` query parameter, an array of strings. The parameter takes user IDs, so he needs the design lead's ID first. He enumerates the users of the relevant organization with `GET /v1/compliance/organizations/{org_uuid}/users`, substituting the organization's UUID for `{org_uuid}`. He then passes that ID in `user_ids[]`. Since the parameter is an array, the same request can include several people's IDs when a whole team moves.